Dario manages catalogue data for a furniture retailer. His agent on Claude Managed Agents writes programs to process product listings, and he would like those programs to use only the helpers that his team has already saved.

Such a program is called a plan, and every workflow run follows one. In the beta Agents API, the workflows configuration (`BetaManagedAgentsMultiagentWorkflowsEnabledParams`) has an optional `inline_agents` field that controls whether a run's plan can define inline agents, meaning agents that the plan defines itself and that are not saved. Its default is enabled, so Dario's plans can define them until he disables the field.

Disabling it brings a requirement: `predefined_agents`, the list of saved agents that a plan can use, must then name at least one agent. Dario disables `inline_agents` and puts his team's saved listing agents in that list.